HTTP `409` has two meanings in the organization webhooks API (Claude API, beta, served under `/v1/organizations/webhooks`). One is a URL clash: carrying out the request would leave two enabled organization webhook endpoints with the same URL. The other is a timing clash: a different request changed the organization's endpoints at the same time. For the timing clash, send the request again.